A print shop's developer, Adaeze, wants customers to move artwork files between Claude and her order system. Her testers added the shop's MCP server by typing its URL into Claude, and she can't get files to pass through that connection.

What she needs is file transfers, and her setup rules them out. A server added by URL is a custom connector, and file transfers are not available to custom connectors. Where the feature is available, it works only for a directory connector, an MCP server listed in Anthropic's directory after review, and only when that listing meets the file transfer requirements.

Adaeze therefore has to submit the server to the directory and make the listing satisfy those requirements. A single server URL suits her plan, since Claude doesn't transfer files for a listing with a URL pattern such as `{tenant}.mcp.example.com`.